Ingrid added a refusal to her Claude Code mod, and now she wants to know what the refusal does to her session, and why a colleague's mod has started reporting an error that contains her own wording.

What `{ deny: reason }` does in a `settings.read` hook depends on who is reading. When Claude Code reads settings, which triggers the hook from v2.1.304 on, the session keeps the settings as they were merged before any hook answered, and the debug log records her `reason`. When a mod is the reader, its `$.settings.read` call rejects with `<calling mod>: $.settings.read: <reason>`, which explains her colleague's error.

On a Team or Enterprise login or a managed machine, the built-in guard can skip the hook in a mod she installs or loads with `--plugin-dir`.